**Default-on audit logging for actions that hold secrets**

Webhook signing secrets and vault credentials benefit from audit logging that is on by default, and this shapes how CloudTrail labels the webhook and vault actions of Claude Platform on AWS. It puts them in the same class as control-plane work such as creating a workspace, registering an external key, updating a telemetry destination, reading compliance activities or requesting a rate limit increase. That class is the Management event, as opposed to the Data event.